**A Zoom Phone Integration in Order: Seven Stages**

The phone skill of the partner-built Zoom plugin, found in Anthropic's knowledge-work-plugins repository on GitHub, divides the life of a Zoom Phone integration into seven stages. They run in this sequence.

1. **Provision.** The account has Zoom Phone. SMS enablement is optional.
2. **Authorize.** An OAuth app is installed, with scopes that match the Phone operations the integration needs.
3. **Initialize UI.** The app loads the iframe or script for Smart Embed, the embedded Zoom Phone frame. It waits for `onZoomPhoneIframeApiReady`, and then it sends `zp-init-config` and registers its event handlers.
4. **Engage.** Calls and text messages are started via `zp-make-call` or `zp-input-sms`. Events come back to the app: the `zp-call-*` family, `zp-sms-log-event`, and optionally AI, contact and notes events.
5. **Persist.** Snapshots of events are saved under the key `callId`. Once the call has completed, they are reconciled to call history or call element records.
6. **Post-call.** Call notes or a disposition are saved, and links to a recording or voicemail may be saved as well.
7. **Operate.** Deprecations are tracked, and updates to endpoint and event mappings are applied.

Read as a timeline, the first two stages concern the account and its authorization, and the third prepares the interface. Stages four to six follow a conversation from its start to the records left afterward, while the seventh covers upkeep of the integration.